**Q: Using the `anthropic` Python package. How do I get one helper to take either a string or Claude's whole response when adding to history?**

Import the `Message` type and test for it when setting `content`:

```python
from anthropic.types import Message

def add_user_message(messages, message):
    user_message = {
        "role": "user",
        "content": message.content if isinstance(message, Message) else message
    }
    messages.append(user_message)

def add_assistant_message(messages, message):
    assistant_message = {
        "role": "assistant",
        "content": message.content if isinstance(message, Message) else message
    }
    messages.append(assistant_message)
```

Given a complete `Message` object, the helper stores its `content`. Anything else is stored as passed. Each function therefore accepts three inputs: a string, a list of blocks (tool result blocks, for example), or a complete message object. That flexibility is what conversations with tools require, since Claude's responses can hold text and tool use blocks together.